**Discovering available commands and output styles**

An application built on the Python Agent SDK might want to know which commands and output styles it can offer. Those details are part of the server's initialization info, which arrives as a dictionary or as `None`, so check the value before using it. The method that fetches it is `get_server_info()` on `ClaudeSDKClient`.

```python
import asyncio
from claude_agent_sdk import ClaudeSDKClient


async def main():
    async with ClaudeSDKClient() as client:
        info = await client.get_server_info()
        if info:
            print(info)


asyncio.run(main())
```